Sofia is hand-writing the managed profile that her insurance brokerage pushes to laptops. She wants Claude Desktop users to sign in to the LLM gateway through the company's Okta page, and so far her draft contains only `inferenceCredentialKind` set to `interactive`.

One key isn't enough. To turn on gateway single sign-on through an identity provider, Claude Desktop needs `inferenceCredentialKind` set to `interactive` and also `inferenceGatewayOidc`, which holds the provider's details. On its own, `interactive` selects a different mode, in which the gateway itself acts as the authorization server.

In a macOS `.mobileconfig` payload, Sofia supplies both keys:

```xml
<key>inferenceCredentialKind</key>
<string>interactive</string>
<key>inferenceGatewayOidc</key>
<string>{"issuer":"https://YOUR_ORG.okta.com","clientId":"YOUR_CLIENT_ID","redirectPort":53180}</string>
```

She replaces the placeholders with her Okta issuer, client ID and registered port. The same two-key rule applies to Microsoft Entra ID and other OpenID Connect providers.